**The response came back as text although the prompt asked for a tool**

This outcome is possible on Claude API models that can't be forced to call a tool, among them Claude Opus 5.6, Claude Fable 5.2 and Claude Sonnet 5.5. On those models, the `tool_choice` types `any` and `tool` return a 400 error. A sentence in the prompt, such as "Use get_weather for questions about current conditions," guides the model but doesn't guarantee a call. Your code therefore has to check the response for a content block of type `tool_use`, with `tool_choice` kept at its default:

```json
{ "tool_choice": { "type": "auto" } }
```